**Reply first, then download the footage**

Ana's transcription service runs over HTTP. When Claude Code calls it, the handler downloads a large recording, converts it, and only then returns a ticket for the transcription job. With big files, the ticket goes out too late.

Her service is a Model Context Protocol (MCP) server that uses the tasks extension, which lets it answer a long `tools/call` with a task object and deliver the result later. On an HTTP server or a claude.ai connector server, that task answer has to start within Claude Code's per-request timer. Slow preparation before the answer uses up that time.

The handler should accept the job, assign a `taskId`, and answer with `"resultType": "task"` and `"status": "working"` first. The download, conversion and transcription happen afterward, while Claude Code checks progress through `tasks/get` requests.